**Listing vaults with AWS credentials**

A team holding an AWS access key ID, secret access key and session token lists its vaults by having curl sign the request with SigV4. The region appears twice, once in the hostname and once in the signing string, which ends in `aws-external-anthropic`. The workspace ID goes in a header.

```bash
curl https://aws-external-anthropic.$AWS_REGION.api.aws/v1/vaults \
    -H 'anthropic-version: 2026-10-21' \
    -H 'anthropic-beta: managed-agents-2026-04-01' \
    --aws-sigv4 "aws:amz:$AWS_REGION:aws-external-anthropic" \
    --user "$AWS_ACCESS_KEY_ID:$AWS_SECRET_ACCESS_KEY" \
    -H "x-amz-security-token: $AWS_SESSION_TOKEN" \
    -H "anthropic-workspace-id: $ANTHROPIC_AWS_WORKSPACE_ID"
```

This is the Claude Platform on AWS form of List Vaults, the beta `GET /v1/vaults` endpoint.